Dele is building a Claude connector for a bike shop. He wants visitors to start without logging in, but he isn't sure which of his tools can stay open.

Lazy authentication for MCP servers begins with that decision. The tools are split into two groups: public ones that anyone can call, and protected ones that act on the signed-in user's data. Claude can call public tools before any sign-in, so that group should hold only tools that are safe without an identity, such as browsing a public catalog.

In the example Express server, written in TypeScript on `@modelcontextprotocol/sdk`, `list_products` is public and `get_my_orders` is protected. Protected names go in a set that the HTTP handler checks:

```ts
const PROTECTED_TOOLS = new Set(["get_my_orders"]);
```

Dele lists his own account-specific tools there and leaves the catalog tools out.